**`ant` printed a note naming a credential I didn't intend**

*I passed my Google Cloud project and workspace flags, and the CLI announced it was using something else. I thought those flags settled the matter. I'm targeting Claude Models on Google Cloud (Anthropic managed).*

That note appears when more than one credential is set, and it names the one `ant` uses. The Google Cloud settings don't guarantee the outcome: the CLI can use an API key, an authentication token, or a configuration profile instead.

Before running `ant` against this offering, clear any API key and authentication token, drop `--profile`, and unset `ANTHROPIC_PROFILE`. A stale profile name is also a problem, since the CLI stops with an error if the named profile doesn't exist. Anthropic's federation variables, such as `ANTHROPIC_FEDERATION_RULE_ID`, should be unset as well.